A new hire at a fitness-coaching startup is told to stand up the agent server on the company's cloud account. She needs the software and doesn't know whether the company has been granted it yet.

The software is self-hosted Claude Managed Agents, the option in which you host both the service and the sandboxes. How she gets it depends on the company's status:

1. If the company has no access yet, she contacts its Anthropic account team to request access to the download.
2. If she belongs to a Claude Console organization that already has access, she signs in to the Claude Console at https://platform.claude.com and switches to that organization.

With access in place, she can start a server and run a first session. Using the hosted service first isn't required.